**Q: There's no status field on a Managed Agents deployment run. How do I tell whether it worked, and can a run have both a session and an error?**

It can't have both, and it can't have neither. In a deployment run from the Claude API's beta `GET /v1/deployment_runs` endpoint, exactly one of `session_id` and `error` is non-null. A successful run has `session_id` populated and `error` null. When session creation failed, `error` holds an object with a `type` and a `message`, and `session_id` is null.

Checking either field is therefore enough to classify the run. Keep in mind that `error` reports a failure to create the session, such as an archived environment or a rate-limited request.